**Team collaboration in a Claude project**

A shared Claude project is an environment where multiple members can contribute documents, create chats and work together. Chats in the project can also be made public, which lets teammates view them and build on the work. Sharing a project with members of an organization is available on Claude for Work plans (Team and Enterprise), and each member's permission level controls who can make changes.